`UserPromptExpansionHookInput` is the input type of the `UserPromptExpansion` hook event in the TypeScript Agent SDK. Its `expansion_type` field takes one of two values, `"slash_command"` or `"mcp_prompt"`. The strings `command_name`, `command_args` and `prompt` are always included, and `command_source` is an optional string. The type extends `BaseHookInput`, which all hook inputs share.

```typescript
type UserPromptExpansionHookInput = BaseHookInput & {
  hook_event_name: "UserPromptExpansion";
  expansion_type: "slash_command" | "mcp_prompt";
  command_name: string;
  command_args: string;
  command_source?: string;
  prompt: string;
};
```